A junior analyst at a brokerage has a finished spreadsheet of a company's numbers and wonders how it becomes the middle chapters of a Word report. Pasting tabs would leave the figures unexplained.

The initiating-coverage skill, part of the equity-research vertical plugin in Anthropic's financial-services GitHub repository, covers this in Phase C of Task 5 (Report Assembly). Phase C tells Claude to build Section 3, Financial Analysis, on pages 18-30 of the DOCX report. The workflow says the phase "requires NEW WRITING interpreting quantitative data." Two skills share the job. The XLSX skill reads the Excel financial model from Task 2, and that data informs the new analytical writing. The DOCX skill creates Word tables from the Excel data. Task 5 must not start until Tasks 1-4 are all complete.